`sandbox.filesystem.denyRead` entries, which block reads by sandboxed commands in Claude Code, are merged across every settings scope that the session loads. Two exceptions limit them. When `sandbox.filesystem.disabled` is `true`, Claude Code doesn't enforce the entries. On Linux and WSL2, the working directory and any path you grant write access to remain readable when they are at or inside a listed path.